**Q: How does the Workforce Identity login open in Claude Desktop, and what redirect URI do I register?**

The key `inferenceVertexWorkforceAuthFlow`, available since version 1.25927.0, controls this in Claude Desktop on 3P (third-party inference) with Google Cloud's Agent Platform, formerly Vertex AI. Workforce Identity sign-in means users log in with your own identity provider (IdP), and the key accepts two values:

- `browser` runs the sign-in in the system browser and is the default.
- `broker` runs it through the OS Microsoft Entra broker. It needs Microsoft Entra ID and does not work on Linux.

For `browser`, register the redirect URI `http://127.0.0.1:<port>/callback` with your IdP. For Entra, register `http://127.0.0.1/callback`, with no port.